**Ample Computer: Hosting Operated by Claude**

Ample Computer is a plugin in the Claude marketplace, listed at claude.com/marketplace/plugins/ample-computer. Its listing describes it as website and app hosting that Claude runs on the user's behalf. Through the plugin, Claude deploys websites, web apps and APIs, publishes them online with a live URL, and adds databases, file storage and servers.

The working model, according to the listing, has two possible starting points. A person can tell Claude what they want to build, or they can share code that they already have. In either case Claude deploys the result and publishes it online with a live web link. The listing states: "You don't need to set up servers, Docker or a cloud dashboard."

How an app gets set up depends on the language it is written in. Ample Computer handles setup on its own for static websites and for apps in nine languages and platforms: Node.js, Python, Go, Ruby, PHP, Java, .NET, Elixir and Rust. A project in any other language follows a different path, in which Claude can create a server, install what the app needs and run it there. A Ruby web app therefore falls under the automatic setup, while an app in a language outside those nine runs on a server that Claude creates and prepares.

Getting an account takes one of two sign-in methods: a Google login, or a code sent to the user's email address. Every new Ample Computer account begins on the free plan, and no credit card is needed.